A federation rule's `token_lifetime_seconds` sets a ceiling, not a guarantee, on the life of the Anthropic access token that Workload Identity Federation mints for Claude API calls. It defaults to 3,600 seconds. When the identity provider's JWT is close to expiring, the minted token can last for less time, since it is also limited to twice that JWT's remaining lifetime. Whatever the two bounds produce, the lifetime is never below 60 seconds.